Anthropic's earnings-analysis skill, in the anthropics/financial-services repository, keeps an earnings update in summary format. It allows 1-3 tables, which are summaries and not comprehensive. A full P&L (profit and loss statement), cash flow statement or balance sheet is left out, and just the key metrics appear. The skill assumes that the reader has already seen the initiation report on the company.